**Create tunnel is skipped for additional installs**

**Create tunnel** is the first step for a new Claude Enterprise MCP tunnel, and it is not repeated when the same tunnel gets another install. In that case the Owner goes to the tunnel's existing page in claude.ai instead. There the Owner creates a fresh connect token, the credential a tunnel client connects with, and gives it a name for the new install.